A headphone brand sells worldwide, and customer reviews arrive on its store pages in many languages. The developer's pipeline translates each review first and then runs an English-only classifier. A colleague suggests training one classifier per market, and a manager suggests hiring native speakers.

All three ideas carry the usual per-language cost. Traditional machine learning typically requires either a separate model or an extensive translation process for each supported language. Human moderation requires a workforce fluent in every one of them.

Claude's multilingual capabilities let it classify content in various languages without separate models or extensive translation, which streamlines content moderation for a global customer base. Through the Claude API, the developer can have Claude classify the reviews against the brand's moderation categories. The set of allowed and disallowed examples prepared beforehand is a sensible place for hard reviews from several markets.